# Questions and answers: 400 errors on the `fallbacks` field

These answers concern server-side fallback on the Claude API, a beta that retries a refused request on another model named through `fallbacks`. Every error here is a 400 `invalid_request_error`.

**Why does the API say `fallbacks: Extra inputs are not permitted`?**
There are two possibilities. The request may lack an accepted `server-side-fallback` beta, in which case send `server-side-fallback-2026-07-01`. Or the platform doesn't take the field, and client-side fallback is the alternative.

**Can the requested model appear in its own fallback list?**
No. That entry fails with the message below, as does a model you can't access or one outside the requested model's list. Replace it with a permitted fallback model.

```text
'{entry}' is not a valid fallback target for '{model}'. See this model's `allowed_fallback_models` on GET /v1/models/{model}.
```

**What is wrong with this entry?**

```json
{ "model": "<permitted fallback model>", "thinking": { "type": "between_tools" } }
```

An entry can't use that thinking type. The API answers:

```text
fallbacks.{index}.thinking: `thinking.type` "between_tools" cannot be set on a fallback entry; set it on the top-level `thinking` instead
```

Move the setting up to the request, or choose a different type for the entry.

**What does "the effective fallback request for '{entry}' is invalid" mean?**
The effective request is your request with the entry's settings applied, and it isn't valid for that fallback model. The message names the overridden `{field}` and ends with a `{reason}`, which says how to change the field on the entry.